**`loop.add_signal_handler` in a sandbox entrypoint**

`loop.add_signal_handler` connects `SIGINT` and `SIGTERM` to cancellation of the worker's task in a Python SDK entrypoint for a self-hosted Claude Managed Agents (beta) sandbox. With `worker` as an `EnvironmentWorker`:

```python
task = asyncio.create_task(worker.handle_item())
loop = asyncio.get_running_loop()
for signum in (signal.SIGINT, signal.SIGTERM):
    loop.add_signal_handler(signum, task.cancel)
with contextlib.suppress(asyncio.CancelledError):
    await task
```

When the container is stopped, the cancellation lets the worker upload memory files that changed and remove the memory store directories before exiting. The final block suppresses `asyncio.CancelledError` while the task is awaited.